An application written against `text_editor_20250728` handles four text editor tool commands from Claude: `view`, `create`, `str_replace` and `insert`. The initial version of October 22, 2024, `text_editor_20241022`, had a fifth. That command was dropped in `text_editor_20250429` on April 29, 2025, and it stayed out when `text_editor_20250728` followed on July 28, 2025. Its name was `undo_edit`, and neither of those two later versions includes it.